**Branching on batch errors without relying on wording**

Error-handling code that compares explanation text like "Overloaded" can break, because the Claude API may change the wording of that text in errored Message Batch results. The explanation is written for people to read and lives in the nested error object's `message` field. For program logic, use the broad category of the error, for example `overloaded_error`, which the same object gives in its `type` field.